# Troubleshooting: the Claude Agent SDK install has no Claude Code binary

**Symptom.** The Claude Agent SDK package is installed, but no Claude Code binary came with it.

**Background.** The Python SDK and the TypeScript SDK each ship with a native Claude Code binary inside the install. For that reason most developers never install Claude Code separately. Some installs arrive without the binary, and the cause differs by language.

**Python: pip installed the source distribution.** When pip installs the source distribution of `claude-agent-sdk` in place of a platform wheel (a package built for a specific platform), nothing is bundled. ARM64 Windows is one case where this happens.

*Fix:* install Claude Code natively. The Python SDK finds the native install on your `PATH`.

**TypeScript: optional dependencies were skipped.** The package `@anthropic-ai/claude-agent-sdk` delivers its binary through npm optional dependencies. Any install that skips them gets no binary, even on a supported platform. This command is an example:

```bash
npm ci --omit=optional
```

*Fix, option A:* reinstall without skipping optional dependencies.

*Fix, option B:* install Claude Code natively and set `pathToClaudeCodeExecutable` to the path of that install.

**Telling the two fixes apart.** A native Claude Code install solves the problem in both languages, but the SDK locates it differently. In Python the lookup goes through `PATH`. In TypeScript you supply the location with `pathToClaudeCodeExecutable`.